**Q: Install command for PulseAudio, for the Zoom Video SDK on Linux?**

Two apt commands, as given in the Linux PulseAudio guide that ships with the Zoom plugin for Claude (in the anthropics/knowledge-work-plugins repository). Refresh the package lists first, then install the `pulseaudio` package:

```bash
sudo apt update
sudo apt install -y pulseaudio
```

The guide includes this step because the Zoom Video SDK for Linux requires PulseAudio for raw audio functions, and the audio raw data callbacks will not work without it. Installation is followed in the guide by a configuration step and by starting PulseAudio if it is not yet running.